**Q: I've skipped Claude Code because I thought it was terminal-only, and I live in my IDE. Is there some cut-down editor version?**

It isn't terminal-only, and the editor version isn't cut down. Claude Code is available as a VS Code extension and as a JetBrains plugin. Both embed the same agent in your editor, with the same model and the same features, so you don't have to keep switching over to a terminal window.

To install it, open your editor's extension marketplace, search for "Claude Code", and hit install. Expect to be running in under a minute.